`anthropic.Anthropic` is the client class of the Anthropic Python SDK, and the Claude Cookbook guide to retrieval augmented generation (RAG), published July 2, 2024, creates one before making any request to Claude. Its constructor is given an `api_key` read from the `ANTHROPIC_API_KEY` environment variable. That argument repeats the default behavior, so it can be left out and the client still uses the same variable.

```python
import os
import anthropic

client = anthropic.Anthropic(
    # This is the default and can be omitted
    api_key=os.getenv("ANTHROPIC_API_KEY"),
)
```